**What an aging local session returns**

A request to the Claude Enterprise Compliance API endpoint `GET /v1/compliance/apps/sessions/local/{session_id}/messages` gets a 400 for a badly formed session ID. It gets a 404 in four situations: all calls are past retention, zero data retention is in effect, the session is nonexistent, or its organization is unreadable by the key. A partly expired session still yields a transcript, in which one placeholder stands ahead of the messages that remain. That placeholder has provenance type `content_unavailable` and reason `retention_elapsed`.